# Self-test: reading project tags error responses

These questions cover the Claude Admin API for project tags, a beta feature that uses the header `ce-project-tags-2026-10-09`.

**1. What went wrong in this response, and what is the fix?**

```json
{
  "type": "error",
  "error": {
    "type": "invalid_request_error",
    "message": "tags: every key must name a tag key defined in claude.ai's settings",
    "details": {
      "error_code": "unknown_tag_key"
    }
  },
  "request_id": "req_018EeWyXxfu5pfWkrYcMdjWG"
}
```

This is a `400` error. One of the names in the request's `tags` field isn't a tag key of the organization. List the tag keys, then copy the `key` of the one you meant so that it matches exactly.

**2. Which field identifies the cause for a program?**

`error.details.error_code` does. The body follows the standard error shape, and many `400` and `403` errors fill in that field.

**3. Would a `404` response have the same field?**

Don't expect it. Most errors outside that group, including `404` errors, omit the `details` object.

**4. A `403` arrives with `ip_not_in_allowed_range`. Does a different Admin API key address it?**

No. The code says that the request originated outside the organization's IP allowlist. The remedy is to send it from an allowed address.

**5. A project is seconds old, and a request for it returns `404`. Will the SDK try again?**

It won't. A newly created project can return `404` for a short time, and your own code has to repeat the request.

**6. Does that advice extend to a project created last month?**

It doesn't. Any other `404` for a project shouldn't be retried.